A product photographer has a shot saved on his desktop and would like to turn it into a video without first hosting it somewhere. In the README roadmap for @quickdesign/cli, the QuickDesign command-line interface, that ability is planned for v0.4: local-file sources such as `--image ./foo.jpg`, handled by auto-uploading the file to R2, the storage that also serves the tool's result URLs. The roadmap does not mark v0.4 as complete, unlike v0.1 through v0.3, so he shouldn't count on passing a local path yet. The README's own video example gives `--image` a hosted URL, and he can follow that form:

```bash
quickdesign video generate --provider seedance \
  --image https://cdn/foo.jpg --prompt "..."
```